Omar labels his data team's plugin releases in whatever style suits the day: sometimes `v1.4.0`, sometimes just `latest`. His release report shows one label without its letter and the other blank.

This comes from how the Claude Enterprise Plugins API fills `manifest_version` on a plugin version. The field is the manifest's `version`, normalized for display. One leading `v` or `V` is removed. The result is returned only when it meets three conditions: it is 1 to 64 characters long, it starts with a digit, and it uses nothing but ASCII letters, digits, `.`, `+` and `-`. Anything else yields `null`.

So `"v1.4.0"` comes back as `"1.4.0"`, while `"latest"` comes back as `null` because it doesn't begin with a digit. Numeric labels will keep Omar's report filled in.